`access_type` is an optional body parameter of the Claude API's beta Create User Profile endpoint (`POST /v1/user_profiles`). It describes how the platform uses the API for the entity being registered. With `application`, the default, the profile represents an individual end-user of the platform's product. With `passthrough`, it identifies a company the platform resells Claude access to. The returned profile also has an `access_type` field, except under the legacy `user-profiles-2026-03-24` beta header, where that field is absent.

```json
{ "access_type": "passthrough" }
```